**Video and screen share compared in the Zoom Video SDK for Windows**

Both kinds of stream can be shown through a canvas, the `IZoomVideoSDKCanvas` object that is subscribed to a window, but the Zoom plugin's `video-sdk/windows` skill treats them separately. Its reason is the number of streams. Each user has one video stream, so the user object is enough to reach it. A user can have multiple share actions (multi-share), so each share is represented by its own `IZoomVideoSDKShareAction`, which stands for one specific share stream and holds its share status, type and rendering interfaces.

| | Video | Screen share |
|---|---|---|
| Streams per user | One | Possibly several |
| Canvas obtained from | `user->GetVideoCanvas()` | `pShareAction->getShareCanvas()` |
| Status callback | `onUserVideoStatusChanged` | `onUserShareStatusChanged` |
| Aspect in the skill's code | `ZoomVideoSDKVideoAspect_PanAndScan` | `ZoomVideoSDKVideoAspect_Original` |

The two status callbacks behave differently. `onUserVideoStatusChanged(IZoomVideoSDKVideoHelper*, IVideoSDKVector<IZoomVideoSDKUser*>* userList)` goes through the listed users and re-subscribes to each one's video, passing over the current user. A video subscription passes a window, an aspect and a resolution:

```cpp
canvas->subscribeWithView(videoWindow_,
    ZoomVideoSDKVideoAspect_PanAndScan,
    ZoomVideoSDKResolution_Auto);
```

The share callback branches on the status value instead. When a share begins or continues after a pause in status, reported as `ZoomVideoSDKShareStatus_Start` or `ZoomVideoSDKShareStatus_Resume`, the handler calls `shareCanvas->subscribeWithView(shareWindow_, ZoomVideoSDKVideoAspect_Original)`. On `ZoomVideoSDKShareStatus_Stop` it calls `shareCanvas->unSubscribeWithView(shareWindow_)`. Here `videoWindow_` and `shareWindow_` are the application's windows for video and for the share.